**From Inputs to Sections: What the ic-memo Skill Collects and What It Writes**

Anthropic's `ic-memo` skill, in the `anthropics/financial-services` repository, has Claude gather eight kinds of input from the user or from earlier analysis in the session before drafting a private equity investment committee memo. Several of those inputs match a memo section by subject.

**Company overview, business description and management assessment** correspond to Company Overview (1-2 pages), which covers the business and its products/services, customer base and go-to-market, competitive positioning and the management team.

**Industry/market context** corresponds to Industry & Market (1 page): market size and growth, competitive landscape, secular trends or tailwinds, and the regulatory environment.

**The value creation plan or 100-day plan** corresponds to Investment Thesis (1 page). That page gives 3-5 pillars explaining why the investment is attractive, sets 100-day priorities, and lists the levers of organic growth, margin expansion, M&A and multiple expansion.

**Deal terms (price, structure, financing)** correspond to Deal Terms & Structure (1 page), which presents enterprise value and implied multiples, sources & uses, capital structure/leverage and key legal terms.

**Returns analysis (base, upside, downside)** corresponds to Returns Analysis (1 page). It reports IRR (internal rate of return) and MOIC (multiple on invested capital) across those three scenarios, with the key assumptions and a sensitivity analysis.

The two remaining inputs are historical financials covering 3-5 years and due diligence findings across commercial, financial, legal and operational areas.